Woken at night by an alert, a Site Reliability Engineer needs to learn why a service is failing, and she wants to see how any suggested answer was reached. Grafana Assistant, the Claude-powered multi-agent assistant from Grafana Labs, runs this kind of investigation when prompted about service issues. It navigates through logs and metrics, identifies errors, analyzes latency patterns and provides root cause analysis with recommended actions. Anthropic's Grafana case study also describes multi-step automation: the assistant breaks complex observability tasks into logical steps and shows its reasoning and tool usage throughout. The engineer starts the investigation by describing the service issue in natural language, then follows the steps and tools that the assistant displays on its way to a recommendation.